The pptx skill in Anthropic's anthropics/skills repository, which instructs Claude on PowerPoint work, labels seven fonts QA-unreliable: Georgia, Trebuchet MS, Impact, Arial Black, Garamond, Consolas and Palatino Linotype. Their substitutes in the LibreOffice preview have different widths, so overflow checks can be wrong. Calibri Light is treated the same way because its substitution varies by environment. Such fonts are fine for titles and accents with slack. When a user asks for a font outside the skill's safe list, Claude is told to use it where asked, size those containers with about 10% extra slack, and not trust QA text-fit on them.